Five Premium seats at $100 USD each already bring a Claude Team plan to $500 USD in monthly Claude API credits. A sixth seat would be counted from the next billing month's credit, yet the amount would not grow. If the company later removes seats, they stay on the plan until it renews, after which the credit might fall. The reason the sixth seat adds nothing is the cap on the Team credit pool, fixed at $500 USD.